On Claude Fable / Mythos 5/5.1/5.2, Opus 4.6+ and Sonnet 4.6+, the recommended approach is to let the model itself choose whether a request needs thinking and how far to take it. The Claude API calls this adaptive thinking. A C# developer requests it through the Anthropic SDK by giving `Thinking` an instance of `ThinkingConfigAdaptive`.

```csharp
var response = await client.Messages.Create(new MessageCreateParams
{
    Model = "claude-opus-5-6",
    MaxTokens = 16000,
    Thinking = new ThinkingConfigAdaptive { Display = Display.Summarized },
    Messages = [new UserMessageParam { Content = "Solve: 27 * 453" }],
});
```